**"Create/Update meetings"** is the first row of the rate-limit table in the meeting-automation guide of the partner-built Zoom plugin for Claude, found in the anthropics/knowledge-work-plugins repository. The guide gives this Zoom REST API limit as 100 per user per day. It is counted per user and per day, while the table's other rows, for Light and Heavy API calls, are stated per second.